**Accept edits mode and the `mv` command**

Accept edits mode in Claude Code changed in version 2.1.340 (December 8, 2026) to ask before every `mv` command. As a result, headless, background and scheduled runs in that mode needed an allow rule, meaning a permission rule that lets a command run without asking. A rule such as this one covers `mv`:

```
Bash(mv *)
```